A cell biologist notices that the team's binders were designed against a short crystallised fragment of a membrane receptor. He asks whether the chosen surface is even reachable on a living cell. Check A9 of Anthropic's binder-gauntlet skill, native-context checks, exists for this risk: a design made against a bare, truncated crystal construct can target a surface that is glycan-covered or absent on the cell.

The check starts from the target's UniProt entry. It looks near the binder's footprint for N-glycosylation sequons (the sequence motifs for N-linked glycans), annotated glycosites, disulfides, natural variants and isoform boundaries.

It then re-predicts the leads against the full extracellular region, or the full domain architecture, and not just the truncated construct used in design. Finally it checks the binder's approach direction relative to the membrane and to other domains of the target.